**For years I've pinned `temperature` to 0 on labeling jobs. Should I carry that habit over to Claude Haiku 5.5?**

Drop it for this model. When you call Claude Haiku 5.5 (`claude-haiku-5-5`), leave `temperature` out of the request. The same applies to the other two sampling parameters, `top_p` and `top_k`, so swapping one for another isn't the answer either: all three should be omitted.

If your labeling job reads its settings from a config file written for an older model, delete those three keys from the Claude Haiku 5.5 entry. The control you do have on this model is the `effort` parameter, which steers how deeply it thinks and defaults to `medium` on the Claude API.